**How big is the RocketReach database behind the Claude connector, and what is it meant for?**

According to RocketReach's listing in the Claude marketplace, the service searches 700M+ professional profiles and 60M companies. Those figures are RocketReach's own, as stated on its listing. The listing names five kinds of work that the data supports: sales prospecting, lead generation, recruiting, enrichment and research. Enrichment here means filling out a list you already have, for example one that holds only names and employers or LinkedIn URLs. All of this is reached from inside a Claude conversation once the RocketReach connector has been added.